API keys aren't supported on Claude Models on Google Cloud (Anthropic managed), the offering where Anthropic runs the Claude API and you reach it through your Google Cloud project. The restriction covers Admin API keys too. Requests authenticate with Google Cloud credentials, which take the place of both kinds of key on this platform.